Eight tools share the prefix `review_` in one Claude marketplace listing, a third of the 24 tools shown there. They are `review_list`, `review_search`, `review_get`, `review_answer`, `review_request_changes`, `review_snooze`, `review_dismiss` and `review_send`. They belong to the Revnu connector, whose AI growth agent, Revnu, sends anything meant to be published, posted, launched or sent to a review queue for the user's approval.